**Recognizing ID prefixes in the Plugins API**

A prefix hints at what an ID refers to in the Claude Enterprise Plugins API. In the sample Plugin object, `pluginver_` begins the values of `latest_version_id` and `served_version_id`, `marketplace_` begins `marketplace_id`, and `plugin_` begins the Plugin's own `id`, as in `plugin_01JyHfbRkZvD1gW7oTqXc3Ne`. All four fields belong to the object that comes back with status 200 when a Create Plugin request to `POST /v1/organizations/plugins` succeeds.